# Interview Prep: Fast Mode and Caching on the Claude API

**"How would you get faster output without moving to a less capable model?"**

One route is fast mode, requested through the `speed` field. It serves the same model and charges more, so dollars buy the speed and capability stays where it was. That is why it heads the list of tradeoff levers, ahead of options that give up capability or answers.

**"What would you look up before recommending it?"**

The Fast Mode documentation, for specifics that should not be assumed: what gets faster, how rate limits work, what the price multiplier covers, and which features or settings it can't be combined with. An incompatibility with something the application depends on could rule it out.

**"Your fast mode request gets a 429. You retry at standard speed. What could go wrong?"**

A 429 is a rate-limit response. The retry writes more slowly, and there may be a second penalty. The prompt cache holds prefixes of earlier prompts for reuse. If fast and standard speed keep separate cached prefixes, the retry finds a cold cache. A strong answer says to check the documentation on cache sharing and to design the 429 path before launch.

**"Name another way an application can lose its cached prefix."**

Switching the output format in the middle of a conversation while using structured outputs, the feature that holds a response to a schema. Doing so invalidates the prompt cache. The low-latency habit is to fix the schemas and the tool set ahead of time and to avoid generating a schema for each request, because new or changed schemas wait to compile.